**`agents/sentry-triage/*.yaml` in Sentry × Claude Managed Agents**

`agents/sentry-triage/*.yaml` is the set of YAML files that define the vault, the environment and the agent in the claude-quickstarts version of the Sentry × Claude Managed Agents example. Claude Managed Agents is Anthropic's hosted runtime, where an agent and a sandboxed environment are defined once and then run in sessions. The three resources described in these files are created with a setup script and the `ant` CLI:

```sh
./agents/setup.sh
```